**What is `claude-office-inflight`?**

It is where Claude for M365 keeps crash-detection records, one for each add-in pane that is running a tool call. The database is scoped to the device profile, not the individual user. A record holds:

- a random pane ID and the conversation's ID
- the Office app and its version
- the start time and the tool's name
- the identifier of the add-in build that started the call
- whether an extra protection for the scripts Claude runs was on for the pane
- in Excel, Word, and PowerPoint, the document's file path or URL, if it had one when the add-in opened

For a connector's tool, or a tool the add-in does not have, a fixed label replaces the name, and the record notes that the name was checked.